Finding both an unknown certificate or token and a revoked certificate authority (CA) of your own in a Claude Enterprise MCP tunnel leak check means handling the unknown item's case, since just the first applicable case is followed. When the revoked CA is the only finding, calls won't succeed until it has been replaced. The Owner has new connect tokens deployed first if the leak involved a connect token, then asks the engineer to follow "If the CA was revoked".